**One request helper, two parsers for checkpoint verification**

To check a signature from the beta Access Transparency transparency log, a client needs a signed checkpoint and the keys to verify it. A single set of Compliance API headers fetches both:

```bash
-H "x-api-key: $ANTHROPIC_COMPLIANCE_ACCESS_KEY" \
-H "anthropic-version: 2026-10-21"
```

Parsing is where the calls diverge. JSON comes back from `GET https://api.anthropic.com/v1/compliance/transparency_log/keys`, while a `text/plain` C2SP signed note comes back from `GET https://api.anthropic.com/v1/compliance/transparency_log/checkpoint`. The value sent in `x-api-key` is a Compliance Access Key in either case.